# Design note: where a basic RAG pipeline loses points

The basic retrieval augmented generation (RAG) pipeline in the Claude Cookbook guide "Retrieval augmented generation" (July 2, 2024) answers questions about the Claude Documentation. In the recorded run Claude 3 Haiku generated the answers, and Claude 3.5 Sonnet compared each with a reference. Three failed questions show what the judge rejected: a critical omission or a direct contradiction of the reference.

**General advice in place of the documented fact.** On a question about metrics for a classification system, the pipeline offered F1 score, consistency, structure, speed and bias/fairness. The list sounds reasonable, but the reference named two specific measures: 95th percentile response time and average cost per classification. The answer touched on speed only in general terms and never mentioned cost.

**Half of a two-part answer.** The reference gave two key factors for deciding on chain-of-thought (CoT) prompting, in which Claude reasons step by step. One is whether the task needs the in-depth thinking that a human would have to work through, and the other is the latency implications of CoT. The generated answer dwelt on latency and skipped the first factor, which the judge called a significant omission.

**The wrong location.** According to the reference, rate limits were viewed in the Rate Limits tab of the Developer Console, one of the Usage, Cost and Rate Limits tabs released on June 27, 2024 to show API usage, billing details and rate limits. The pipeline pointed to the "Plans and Billing section", and the judge treated that as a contradiction.

A reference set for such a test needs exact names and complete lists, because the judge detects these errors by comparison with the reference.